A logistics company runs its shipment-planning agent through more than one cloud. The platform lead worries that carrying Claude's earlier reasoning between turns might be supported on one provider and missing on another.

What she is asking about is preserved thinking, the feature that determines whether a Claude model can use a thinking block sent back from an earlier turn. Its status is stable on each of these platforms:

- Claude API
- Amazon Bedrock, including bedrock-runtime
- Claude Platform on AWS
- Claude Models on Google Cloud, both Anthropic managed and Google managed
- Microsoft Foundry

On a model with the feature, such as Claude Sonnet 5.5, her agent follows the same practice on all of them and returns assistant turns unmodified. Moving one conversation between platforms is a separate matter: it works like a model switch, and the agent keeps sending the full history.